To add a system prompt such as "Be brief." to a Claude API request in Rust, insert one more call before `.build()`. Adaptive thinking and an effort level are added the same way.

```rust
let question = MessageParam::user("Hello, Claude");
let params = MessageCreateParams::builder()
    .model(Model::ClaudeOpus5_6)
    .max_tokens(1024)
    .messages([question])
    .system("Be brief.")
    .thinking(ThinkingConfigAdaptive::new())
    .output_config(OutputConfig::new().effort(EffortLevel::High))
    .build();
let message = client.messages().create(params).await?;
```

The Anthropic Rust SDK (beta) names these optional methods `system()`, `thinking()` and `output_config()`, all chained on `MessageCreateParams::builder()`.